**Moving from Claude Opus 5.5 to Claude Opus 5.6 with Legacy ZDR**

*Opus 5.5 works for us on the Claude API. Opus 5.6 returns the "must have data retention enabled" 400. We'd like the newer model and we'd like to keep zero data retention. Any route?*

There is one specific to Claude Opus 5.6: check whether your organization can become eligible under legacy zero data retention (Legacy ZDR). The error means your present arrangement doesn't cover that model. Eligibility is something to check, not to assume. Enterprise Frontier Safeguards is another way to keep zero data retention, if your organization qualifies for it. You can also stay on Claude Opus 5.5, which doesn't require data retention. Enabling 30-day retention on a workspace makes the model usable, but it covers that workspace's requests to every model.